**Is there an official Claude Code plugin for PHP, or is it all third-party stuff?**

Anthropic has its own, called php-lsp. It lives in the `plugins/php-lsp` folder of the `anthropics/claude-plugins-official` repository on GitHub, and the `/plugins` folder of that repository holds the internal plugins that Anthropic develops and maintains. The php-lsp plugin brings Intelephense, a language server for PHP, to Claude Code. Through Intelephense it provides code intelligence and diagnostics for PHP code. Intelephense itself is installed separately, as a global npm or yarn package named `intelephense`.